**Filling in `vault_ids` from `claude-lock.json`**

`vault_ids` is the Claude Managed Agents deployment field that names vaults, the containers that hold credentials. Under the Anthropic CLI's `ant apply` (2.18.0 or later) it accepts only `vlt_...` IDs, unlike `agent` and `environment_id`, which take file paths. Apply the vault file first, read its ID from `claude-lock.json`, and copy that ID into the deployment file. Each `resources` key in the lock file is the file's path as the plan prints it.

```sh
ant apply vaults/team.yaml
jq -r '.resources["./vaults/team.yaml"].id' claude-lock.json
```